**One object shape for listed and retrieved local sessions**

Code that reads a session object from the Claude Compliance API's list of local sessions can also read a session fetched on its own, because both calls deliver the same object. The user's email address, held in `user.email_address`, follows identical resolution in the two cases as well. The single-session call that mirrors the list endpoint in this way is the retrieve endpoint, `GET /v1/compliance/apps/sessions/local/{local_session_id}`.